**When I delete a Claude chat, it's wiped from Anthropic's servers that same second, isn't it?**

Not necessarily. On Claude's consumer products, such as Claude Free and Claude Pro, deletion has two parts with different timing. The conversation is removed from your conversation history immediately, so you stop seeing it right away. Deletion from Anthropic's back-end systems happens within 30 days. The chat vanishing from your list therefore doesn't mean the back-end deletion has already finished. This timing describes the consumer products, while commercial products such as Claude for Work and the Claude API are covered separately.